**Session files written as root or with mode `0664`**

Running `sudo claude` on a host can write a session file as root, and a session file can also have the mode `0664`. Either one can keep Claude Desktop from resuming that session in an SSH remote session. The place to look is the file's owner and mode under `~/.claude/projects` on the host. Claude Desktop reports this kind of problem as `The host says that another user owns or can change that session's file`.